`browserFallback` is an option of two Claude Desktop managed settings, `inferenceGatewayOidc` and `inferenceIdpOidc`. It continues the sign-in in the browser when the operating system's account broker is missing or fails. The option was added in v19.28495.1 (2026-12-15), a release entry that also covered 19.28495.0, which some computers got first.